A ski resort's snow-report agent calls a paid weather service, and a teammate asks whether the model can ever read the key.

In Claude Managed Agents (beta), the key can be stored in a vault as an environment variable credential. Code running in the sandbox then sees a placeholder instead of the secret. Managed Agents substitutes the real value only in outgoing HTTPS requests, and only in those going to hosts that the credential allows. The key therefore stays out of the model's direct reach.

There is one exception to tell the teammate about: a service can send the secret back. If the weather provider has a debugging endpoint that echoes request headers, its response would carry the real key into the sandbox. This type of credential is also unavailable with self-hosted sandboxes, where the developer runs the sandbox on their own infrastructure.